**Choosing among the example uses of the Investment Banking plugin for Claude**

The marketplace listing for Claude's Investment Banking plugin names four example uses: CIM Builder, Strip Profile, Merger Model, and Buyer List. The choice among them follows from the work product that a banker needs.

**When the task is a company profile for a pitch book,** the match is Strip Profile, which generates a strip profile of a company. In the listing's example the profile is one page long and the company is a placeholder called "Target Corp". The prompt reads: "Generate a one-page strip profile for Target Corp for our pitch book".

**When the task is analysis of an acquisition,** Merger Model applies. It runs accretion/dilution analysis, and the sample request states both the size of the deal and how it is paid for: "Run an accretion/dilution analysis for a $5B all-stock acquisition".

**When the task is identifying possible buyers for a company,** Buyer List is the relevant use. It assembles a universe of buyers of two types, strategic and financial. The listing illustrates it with "Build a universe of strategic and financial buyers for a B2B SaaS company".

**When the task is a Confidential Information Memorandum,** abbreviated CIM, the use to pick is CIM Builder, which drafts that document.

Of the four, Merger Model is the only one whose example prompt includes a dollar amount.